**When a per-user Claude Desktop policy on Windows has no effect**

A per-user policy that Claude Desktop seems to ignore on Windows may be shadowed by a machine-wide one. The app skips `HKEY_CURRENT_USER\SOFTWARE\Policies\Claude` (HKCU) for as long as any value at all exists in `HKEY_LOCAL_MACHINE\SOFTWARE\Policies\Claude` (HKLM). Team and Enterprise administrators can deploy to either location through Group Policy or Intune policies, but machine-level settings win when both are present, and the recommended place for them is HKLM.